`linked_billing_required` (HTTP 403) is an error code of the Claude Messages API, `POST /v1/messages`. It applies to an organization that can only send requests billed to a customer through Linked billing. The rejected request either bills no user profile or bills one that is linked to the organization itself. To fix it, set `billing_policy.bill_to` to `"user_profile"` and name the customer's user profile in the `anthropic-user-profile-id` header.